Covered Models are a group of models for which Anthropic requires 30-day data retention, unless the customer qualifies to use them with zero data retention. On Claude in Microsoft Foundry, having legacy zero data retention (Legacy ZDR) on an Azure subscription doesn't answer the question of qualification. Customers in that position should still ask their Anthropic account team whether they qualify.